**Q: Eval harness for a Claude for commerce agent: roll my own, or is there a shortcut?**

There is a shortcut in the Claude Code plugin bundled with the Claude for commerce blueprint. Run:

```
/author-commerce-evals
```

It builds an eval suite made of three pieces. You get a runner, the first cases written against your own catalog, and a replay gate for CI. That covers testing the agent as well as gating it in your continuous integration pipeline. The catalog point is useful because the blueprint's vertical examples (retail, travel, telecom, and entertainment) run over fictional data, whereas these cases use the products you really carry.